At an online retailer, an in-house lawyer receives a request from a customer in Dublin for a copy of his personal data and a similar one from a customer in Leeds. She asks how long she has. According to the compliance-check skill in Anthropic's Legal Productivity Plugin, both the GDPR (General Data Protection Regulation), which covers individuals in the EU/EEA, and the UK GDPR, its post-Brexit UK version, call for a substantive response within 30 days. That period can be extended by 60 days with notice. Neither regulation specifies a deadline for an initial acknowledgment, the skill says, though best practice is to acknowledge promptly. She can send each customer a short confirmation now and log the 30-day deadline. The skill advises verifying current requirements with authoritative sources, since they change frequently.